**DestroyAuthService, CleanUPSDK and the setup they close out**

`DestroyAuthService` and `CleanUPSDK()` are the two cleanup calls at the end of the Windows SDK authentication example in the Zoom plugin for Claude. The auth service is destroyed first, if its pointer is set, and `CleanUPSDK()` follows. At the top of the same program, the included headers feature `windows.h`, `zoom_sdk.h` and `auth_service_interface.h`, and the code uses the namespace `ZOOM_SDK_NAMESPACE`.

```cpp
if (g_authService) {
    DestroyAuthService(g_authService);
}
CleanUPSDK();
```